Flourish Financial is a listing in the Claude marketplace, found at claude.com/marketplace/plugins/flourish-financial. Its tagline reads "Securely access and analyze Flourish client data from Claude." The connection runs through the Flourish MCP Server, the server that links Flourish with Claude and gives Claude a set of named tools for working with Flourish client data. The listing page carries an "Add to Claude" button.